A sailing club's passage-planning assistant on Claude Platform checks tides and harbor notes while a skipper waits. Its developer pastes the running time onto the skipper's own text and wonders whether there is a better place for it.

The preferred carrier for an elapsed-time clock is a separate new message after the newest user message, specifically a mid-conversation system message, meaning a system message placed partway through the conversation. That form applies only where the target model accepts one, so support has to be confirmed for the model the assistant calls. If it doesn't accept one, the developer's approach is the right fallback: the clock is written at the end of the newest user message.

In both forms, earlier readings are left as sent so the cached prefix still matches, and the change is checked on an eval, since pressure to finish can cost quality.